# Code review: enabling Claude Code's screen reader mode for a repository

**Proposed change** to the project's `.claude/settings.json`, described as "turn on screen reader mode for Priya, who uses NVDA":

```json
{
  "axScreenReader": true,
  "env": {
    "CLAUDE_AX_SCREEN_READER": "1"
  }
}
```

**Review: changes requested.**

Neither entry will do what the description says. Screen reader mode, which makes Claude Code print plain labeled lines for a screen reader, cannot be switched on by a project. Claude Code ignores `axScreenReader` and an `env` value for `CLAUDE_AX_SCREEN_READER` in `.claude/settings.json`, whatever they are set to. Moving them to `.claude/settings.local.json` won't help, because that file is treated the same way.

There is also a side effect. Teammates who have not enabled the mode some other way will see `Screen reader mode is off: project settings can't turn it on` at startup. People who don't use a screen reader can ignore that line, and each of them could silence it by adding `"axScreenReader": false` to their user settings file. The other remedy is to remove both the key and the variable from the project's settings files, which is what I'd ask for here.

For Priya, the key belongs in her own user settings file:

```json
{
  "axScreenReader": true
}
```

There it covers every session on her machine, in any terminal, including the VS Code integrated terminal. If she works in the chat panel of the Claude Code extension for VS Code, that panel works with her screen reader without this mode on Claude Code v2.1.236 or later.